**Results missing from search, and a refused fetch of the same host**

An agent's searches may never surface a certain host, and a direct attempt to retrieve a page from it may be refused. In Claude Managed Agents (beta header `managed-agents-2026-04-01`), both symptoms occur at runtime when the session's cloud environment has `limited` networking and its `allowed_hosts` does not match that host. `web_search` handles the mismatch by omitting the results. `web_fetch` reports it with an error result named `url_not_allowed`.